When code in the Anthropic SDK for Java already violates a detekt lint rule and the fix is deferred, the violation needs a place to be recorded until someone addresses it. Nobody edits that record by hand, since it is regenerated with the `./scripts/detekt-baseline` script. In the anthropics/anthropic-sdk-java repository this record of pre-existing violations is the detekt baseline, stored in `config/detekt/baseline-*.xml`.